**Will the Claude SDK notice my browser is on another machine and handle uploads and downloads accordingly?**

It can't detect that, so the precautions are up to you. They apply to the beta browser toolset in Python and TypeScript whenever the browser is remote, meaning it shares no filesystem with the SDK process.

For uploads, leave `file_upload` off unless your driver checks upload paths where the browser runs, using a `BetaFilePolicy` of its own. A `BetaFilePolicy` vets the paths and document IDs of each upload, and it also determines whether Claude sees the path of a download.

For downloads, have the remote browser refuse them. The exception is when the browser's own host has the setup that confines downloads.